UI controls and business logic belong in the C# layer when a Windows app uses the Zoom SDK through a C++/CLI wrapper, and the native SDK underneath gets loaded dynamically by way of `sdk_dll_path`. This division of work is set out in "SDK Wrappers and GUI Integration", a guide in the Zoom plugin of Anthropic's knowledge-work-plugins repository, which names the managed namespace that the C# code works with as `ZOOM_SDK_DOTNET_WRAP`.